A food-truck ordering platform translates menus with Claude on OpenShift. Its developer is sketching a sidecar container whose only job would be to watch the clock and fetch a new Claude API credential before the old one lapses.

The sidecar is unnecessary under Workload Identity Federation (WIF), where the pod's projected service account token is exchanged for an Anthropic access token. Once the pod spec sets five environment variables, the Anthropic SDK refreshes that access token automatically:

```yaml
env:
  - name: ANTHROPIC_IDENTITY_TOKEN_FILE
    value: /var/run/secrets/anthropic.com/token
  - name: ANTHROPIC_FEDERATION_RULE_ID
    value: fdrl_...
  - name: ANTHROPIC_ORGANIZATION_ID
    value: 00000000-0000-0000-0000-000000000000
  - name: ANTHROPIC_SERVICE_ACCOUNT_ID
    value: svac_...
  - name: ANTHROPIC_WORKSPACE_ID
    value: wrkspc_...
```

The first variable points to the projected token's mount path. The other four identify the federation rule, the Anthropic organization, the Anthropic service account and the workspace. `ANTHROPIC_WORKSPACE_ID` is required when the rule covers multiple workspaces.